**Allowing the exact runner command up front**

The session allowance for the eval runner is requested before the first unattended round of `/claude-api hillclimb`. The agent running the loop shows the user the exact command that evaluates the Claude-powered app and asks them to allow it for the session. With that in place, no permission prompt can hold up a round while the user is away. The allowance must name that command alone, because it doubles as the loop's security boundary and whatever the command executes inherits the user's standing approval.